A systems analyst supports two sister plants on different business software and has spotted a community-built connector for one of them. She wants to know whether it is a shortcut. The known-systems registry in the Claude for Manufacturing plugin covers both of her systems, Plex and Epicor Kinetic.

Plex (ERP and MES) is rated Tier 3 on the plugin's access tiers, with a REST API, and is usually straightforward because it is cloud-native. Epicor Kinetic is also Tier 3 with a REST API. Its row adds a "Tier 2 seen" note for a CData community MCP (Model Context Protocol) server. That candidate needs a paid CData JDBC driver and runs over local `stdio`. The registry says to evaluate it against the Tier 2 checklist, so she treats it as something to assess rather than to trust.